**`default` and `slack_default` have empty nested schemas**

`default` and `slack_default` are two of the six settings levels, the nested attributes that say where a setting comes from, in the `anthropic_beta_claude_tag_slack_workspaces` data source of the Anthropic Terraform provider (public beta). Under both `items.sources.enabled` and `items.sources.environment_id`, their nested schemas list no attributes of their own. The other four levels each hold an identifier field or a `slack` attribute.

```
items.sources.enabled.default
items.sources.enabled.slack_default
items.sources.environment_id.default
items.sources.environment_id.slack_default
```